Sending a start entry and a finish entry for the same file in one block breaks a rule of the Claude API's browser use tool (`browser_toolset_20260801`): one entry per `download_id` per `browser_state` block. A transfer that fits entirely inside one call is reported by its finish alone, as `download_completed`. Slower transfers have a related rule. Once `download_started` has been sent, don't repeat it on later results while the file is still arriving, because `state_changes` reports every event exactly once.